**Q: Hi! I want Claude to attach a file to a web form using the browser toolset in the Anthropic TypeScript SDK. What do I have to turn on?**

In `browser_toolset_20260801`, the `file_upload` member is off by default. Construct your driver (here `MyBrowser`, with `backend` being whatever reaches your browser) with three options: `configs` to enable the member, a `confirm` approval function, and a `filePolicy`.

```ts
import { BetaNodeFilePolicy } from '@anthropic-ai/sdk/helpers/beta/toolsets/node';

const browser = new MyBrowser(backend, {
  configs: { file_upload: { enabled: true } },
  confirm,
  filePolicy: new BetaNodeFilePolicy({
    uploadRoots: ['/task/uploads'],
    uploadDocumentIds: ['file_011CNha8iCJcU1wXNR6q4V8w'],
    downloadDir: '/task/downloads',
  }),
});
```

`uploadDocumentIds` lists the Files API documents the model may attach. Options alone are not enough: the `MyBrowser` class must also implement `file_upload`. Have `confirm` ask a person for every upload, since the member lets the page read files from the browser host.